**Q: I do patent prosecution work. My understanding is that with DeepIP connected, Claude can pull a USPTO file history and the art cited in the case, and not only run patent searches. Is that right?**

Yes. The DeepIP listing in the Claude marketplace says the connector lets Claude look up USPTO (United States Patent and Trademark Office) prosecution file histories and cited prior art. The same connector handles the patent side too: Claude can run keyword prior-art searches, search patents, search assignees, and retrieve patent details. The connector's tool list includes getFileHistory, getFileHistoryDocument, getPriorArt, getPriorArtDocument, getPatentDetails and searchAssignees. All of them are read-only, so Claude finds and reads these records through DeepIP, an AI patent intelligence platform, without changing anything.